"Seven security projects for defenders to start now," published by Anthropic on December 18, 2026, sets two patching targets. Critical flaws in internet-facing systems should be patched within 24 hours of the patch's release. Other vulnerabilities that are exploited or reachable should be patched within days. The article adds that a patch is not the only route, since a configuration change or a change in security posture can sometimes mitigate a vulnerability on its own.